The `/v1/compliance/review/` paths account for part of what a linked Claude Console organization with Enterprise Frontier Safeguards can use while its Claude Enterprise parent's Compliance API is off. The complete set of working endpoints is:

- `GET /v1/compliance/activities`: Activity Feed, including Access Transparency events
- Endpoints under `/v1/compliance/transparency_log/`: Transparency log
- Endpoints under `/v1/compliance/review/cases` and `/v1/compliance/review/notices`: Safety Cases and Safety Notices
- `GET /v1/compliance/review/items/{item_id}`: flagged messages

Each one requires a credential restricted to that organization.